**Q: I had `enabled = false` in the MCP toolset's `default_config` on my `anthropic_beta_bedrock_agent`. Deleting that line flips it back to true, doesn't it, since true is the default?**

A: No, removing it does not do that. In the Anthropic Terraform provider's resource for a Managed Agents agent on Amazon Bedrock, `tools.mcp_toolset.default_config.enabled` controls whether an MCP server's tools are enabled by default, and it defaults to true if not specified. Once a value is in place, though, removing the attribute from the configuration keeps the current value, which in your case is false. Editing or moving the list entry can reset it, so the retained value is not guaranteed to last. To turn the tools back on, state the value:

```terraform
default_config = { enabled = true }
```